A programmatic tool calling turn on the Claude API begins when Claude decides that it needs a tool configured as callable from code execution. Claude first writes Python that calls the tool as a function, then runs the code in a sandboxed container through code execution. At the tool call, execution pauses and the API returns a `tool_use` block. The developer provides the tool result, and the code picks up again. Claude receives the final output once all code execution has completed and carries on with the task. The code execution tool must be version `code_execution_20260120` or later.